**Rust SDK, Managed Agents sessions: which module has the budget and currency types? I looked for `BetaCurrency` next to `SessionCreateParams`.**

They are split across two paths in the Claude API's Rust crate. The three session types, `SessionCreateParams`, `BetaManagedAgentsBudget` and `BetaManagedAgentsSessionAsyncToolsParams`, come from `anthropic::types::beta::sessions`. The money types, `BetaCurrency` and `BetaMonetaryAmount`, come from one level up, `anthropic::types::beta`.

```rust
use anthropic::types::beta::sessions::{
    BetaManagedAgentsBudget, BetaManagedAgentsSessionAsyncToolsParams, SessionCreateParams,
};
use anthropic::types::beta::{BetaCurrency, BetaMonetaryAmount};
```

Those two `use` statements cover a session that has both a spending cap and async tools. The `sessions` module corresponds to the beta resource `client.beta().sessions()`, following the SDK's pattern of keeping types in the module of their resource.